**Q: I'm new to the Gadget Flow plugin in Claude. If I get too many products back, how can I cut them down to what I can afford, or to what's on sale?**

That job belongs to filter-gadgets, a skill included in the Gadget Flow plugin. According to the plugin's listing in the Claude marketplace, it narrows Gadget Flow products by budget, price range, category, brand, collection, use case, must-have features, availability or current discount. Budget and price range cover what you can afford, and current discount covers what is on sale. The skill is intended for cases such as a shopper adding a budget or saying "under" a price, so a request like "show me the ones under $50" is the sort it is meant to handle.